# Worked example: pausing Claude Tag in channels for two weeks

Priya administers a Claude organization on the Team plan with three Slack workspaces paired to Claude Tag, the feature that answers `@Claude` mentions in Slack. She is reorganizing channels and wants Claude quiet in them for two weeks, with its configuration intact.

**The option she rejects.** Disconnecting a workspace would stop Claude's channel replies there immediately and end her organization's billing for Claude usage in that workspace. It would also delete the workspace's Claude data with no way to undo it, which defeats the purpose of a pause.

**The pause.** She opens **Claude's access > Channels > Slack** and turns off **Respond in channels**, the Team plan's single switch for the channels of every connected workspace. A colleague tests it by mentioning Claude in a channel and receives "Claude is disabled in this channel". Another colleague, who has connected a Claude account, sends Claude a one-to-one direct message and gets an answer as usual.

**A notice during the pause.** On a channel's admin page, Priya reads: "These settings aren't applied while Claude Tag is disabled. They're saved and will take effect once it's enabled." Nothing set on that page has been lost, and turning on **Respond in channels** is what resolves the notice.

**The return.** Two weeks later she turns **Respond in channels** on. The bundles, custom instructions and other settings on the **Slack** page and on the workspace and channel pages apply again. One of the three workspaces remains silent. It had been turned off on its own before the pause, and a workspace in that state stays off together with its channels when the switch comes back on.